# Worked example: one question through the Claude and MongoDB RAG chatbot

The Python chatbot in the Claude Cookbook tutorial "How to build a RAG system using Claude and MongoDB" (March 6, 2024) answers from a collection of tech news articles. RAG stands for retrieval-augmented generation: retrieve context first, then generate. The tutorial's own test question starts the flow:

```python
query = "Give me the best tech stock to invest in and tell me why"
response, source_information = handle_user_query(query, collection)
```

First, `handle_user_query` calls `vector_search(query, collection)`. That function passes the string to `get_embedding`, which uses VoyageAI to turn it into a vector. It then builds a pipeline of a `$vectorSearch` stage and a `$project` stage and finishes with:

```python
results = collection.aggregate(pipeline)
return list(results)
```

The documents in that list have no `_id` or `embedding` field, but each carries a search score, because of this stage:

```python
{"$project": {"_id": 0, "embedding": 0, "score": {"$meta": "vectorSearchScore"}}}
```

Second, the documents are flattened into one string called `search_result`. Every document contributes a newline-terminated entry built from `title`, `companyName`, `companyUrl`, `published_at`, `url` and `description`. Lookups take the form `result.get('companyUrl', 'N/A')`, so an article with no company URL is rendered as `Company URL: N/A`.

Third, the question and that context string both go to the base model, `claude-opus-5-5`, through `client.messages.create`.

Last, the answer is pulled from the text blocks of the API response and returned with the context:

```python
response_text = "".join(block.text for block in response.content if block.type == "text")
return response_text, search_result
```

The caller's `response` therefore holds Claude's text, and `source_information` holds the compiled article entries.